A home baker burned a tray of rolls because the countdown on his phone's home screen reached zero in silence. He assumed his volume was off, but the behavior is by design. He had asked Claude for the countdown as a custom widget in Claude for Android, a beta feature on the Pro, Max, and Ultra plans, and a timer or reminder on such a widget doesn't ring or send a notification.

The widget suits things he will look at on the home screen, such as a count of batches or a list of ingredients. For a deadline where he needs a sound or an alert, like pulling bread from the oven, a Claude widget timer won't supply one, and he has to rely on something else.